The Anthropic SDK's OpenTelemetry span for a stream, `anthropic.messages.create`, doesn't become the parent of spans that your application starts while reading that stream. Those spans appear beside it in the trace as siblings. When you want them grouped with the Claude request, create a span of your own that encloses two things: the SDK call that opens the stream and the loop that reads it.